**Q: Which credential do I need for Claude Enterprise cost reports by project tag? I was going to use the key from our parent organization.**

That key won't work for this, because a parent organization's key can't report by project tag. You need an Analytics API key that has the `read:analytics` scope. Your organization's primary owner provides it in two steps: they turn on the Analytics API, then create the key. With that key you can request the Usage and Cost Analytics API's reports by claude.ai project and by project tag (a label such as a cost code on a project), which are in beta under the header `analytics-usage-cost-2026-08-24`.